**Q: I do maritime work, which isn't on the practice list in the commercial-legal setup. I suppose I have to pick the closest category and live with it?**

You don't. The cold-start-interview skill of the Commercial Counsel plugin (anthropics/claude-for-legal) names maritime among the practices outside its standard categories, along with international arbitration, public international law, amicus-only work, academic consulting, pro bono panels, tribal court and military justice. In such cases it tells Claude to invite a description in your own words and build the practice profile from that, flagging which template fields were filled, which were adapted and which were left empty because they don't apply. The skill gives its reasoning directly: "A profile built from a forced fit is worse than a sparse profile built from what's actually true."